Two Claude models with different input prices can end up with the same price for cached reads. Claude Fable 5.2 at $8 per million input tokens and Claude Opus 5.6 at $4 both work out to $0.20, because Fable 5.2 bills reads at 2.5% of base input and Opus 5.6 at 5%. Prompt caching reads have three such tiers. The 2.5% tier also holds Fable 5.1, Mythos 5.2 and Mythos 5.1, the 5% tier also holds Opus 5.5, Sonnet 5.6 and Sonnet 5.5, and other models pay 10%.